A sequencing facility scientist sees that one library has 72% of its reads mapped, 45% mitochondrial reads and 25% duplicates, and must tell the customer whether those numbers are a concern. The bio-research plugin's nf-core/atacseq 2.1.2 reference (anthropics/knowledge-work-plugins) rates read-level ATAC-seq quality in three bands.

For mapped reads, above 80% is good, 60-80% is acceptable and below 60% is poor. For mitochondrial reads, below 20% is good, 20-40% is acceptable and above 40% is poor. For duplicates, below 30% is good, 30-50% is acceptable and above 50% is poor. A higher figure is better for mapping, while lower figures are better for the other two.

By the reference's bands, this library is acceptable on mapping, poor on mitochondrial content and good on duplicates.